**Daily usage in Zoom Video SDK**

Daily usage for Zoom Video SDK comes from a report endpoint whose path ends in `daily`. An integration requests it like this:

```
GET https://api.zoom.us/v2/videosdk/report/daily
```

The partner-built Zoom plugin for Claude (anthropics/knowledge-work-plugins) summarizes this call as "Get daily usage report" in its Video SDK API reference, places it with the other Video SDK Reports operations, and gives its operation ID as `vsdkReportDaily`. Required scopes should be confirmed on the Zoom API Hub page for the operation.